**Three Kinds of PDF in Basic Docs, Compared**

Basic Docs is a Claude marketplace plugin that deals with PDFs in three different ways: it fills out government forms, it makes documents such as invoices, and it covers merging files that a person already has. The table sets these side by side, based on the plugin's listing.

| | Government forms | Created documents | Merged PDFs |
|---|---|---|---|
| What it covers | The W-9, the I-9, USCIS forms such as the I-130 and the N-400, the U.S. passport application (DS-11) | An invoice, a receipt, an estimate, a timesheet, a résumé or a cover letter | Files to be joined into one |
| Starting material | The form and the person's answers | What the person says in the chat | The person's own PDFs |
| Result | A filled form | A PDF made on basicdocs.app, which the person checks and downloads | Files joined in the order the person chooses |

Created documents are the job of the basicdocs-documents component. Merging belongs to basicdocs-merge-pdf, which is meant for when someone asks how to merge, combine or join PDFs and which covers the page basicdocs.app/merge-pdf.

The listing makes separate statements about where data goes. Answers stay in the link that the plugin provides. A PDF that a person sends is deleted after 24 hours. Merging works differently from sending: the files are joined in the person's browser and are never uploaded.

For the plugin as a whole, the listing says that Basic Docs is free and that no account is needed.